In earlier versions of Claude Code, a `claude -p` run started inside a session used the enclosing session's ID and transcript. Operators of self-hosted runners who want that behavior can turn it on as of version 2.1.317. The switch is `CLAUDE_CODE_DISABLE_NESTED_SESSION_ID`, and the value to give it on the runner is `1`.